# Code review: checking for Red Team Access on a Claude API user profile

The submitted Python function takes a parsed `UserProfile` from the Claude API's list of user profiles and decides whether the customer has Red Team Access in Anthropic's Cyber Verification Program.

```python
def has_red_team_access(profile):
    return profile["programs"]["cyber"]["status"] == "active"
```

**Comment 1: `cyber` can be `null`.** That is its value when the profile has no status in the program, so the lookup would raise an error.

**Comment 2: the list is the wrong input.** A list or update response can show `null`, or a status other than `active`, for a profile that reads `active` on retrieval. A response also reports every tier or none. Retrieval normally returns a key for each tier, applicable or not, while the list returns `{}`, which is no evidence of inactive tiers.

**Comment 3: `status` is too coarse.** It reads `active` when any one tier is `active`, and also when the profile has the program's access to earlier models. That access is not a tier, so `status` can be `active` while every tier is `inactive`.

**Comment 4: read the tier itself.** The keys are `a` (Specialized Access), `b` (Red Team Access) and `c` (Defense Access), and none implies another. Anthropic may add tiers, so ignore unknown keys.

```python
def has_red_team_access(retrieved_profile):
    cyber = retrieved_profile["programs"]["cyber"]
    if cyber is None:
        return False
    if cyber["tiers"] == {}:
        return None  # tiers not reported
    return cyber["tiers"]["b"]["status"] == "active"
```

**Comment 5: do not label an `inactive` tier as "declined".** The response gives no reason. The tier could be in review, declined, withdrawn, never applied for, or approved but not applied to this profile.

Retrieve the profile with no user-profiles beta header, because `user-profiles-2026-09-04` and earlier headers omit `programs`.